A developer is tired of spelling out each step of a workflow in advance for the AI model in her product, and she asks whether another company got past that problem. Kay Zhu, co-founder and CTO of Genspark, an all-in-one AI workspace for business, reports that his did.

According to Anthropic's Problem Solvers page, Zhu chose Claude for its reasoning capabilities. He described the difference this way: "With every other model, we had to predefine every step. Anthropic's model changed everything about how we build." The comparison is Zhu's account of Genspark's experience, and he does not name a model version. The page adds that he found something beyond the model, a close partnership with Anthropic that let him take Genspark further than he could alone.